Anthropic's Claude adoption roadmap for financial firms treats champions starting to build their own skills as a strong signal that a pilot is working. It illustrates this with a credit analyst who has been running a memo workflow by hand. She turns it into a skill with the firm's template, credit policy and approval flow embedded, and the rest of the organization can begin using that skill immediately.